Thirty plugins vanished overnight from a theater company's inventory sheet, and the developer's event search for individual deletions found nothing.

Marketplace-level actions have their own events on the Compliance API Activity Feed for Claude Enterprise:

- `marketplace_created` is emitted when the first upload creates the library marketplace.
- `marketplace_updated` covers two cases: the marketplace's default installation setting changes, or an administrator or owner starts a synchronization in claude.ai.
- `marketplace_deleted` is emitted when a marketplace is deleted in claude.ai together with its plugins.

The third is one possible explanation for the gap, because it comes with no per-plugin events. Searching the feed for `marketplace_deleted` shows whether a whole marketplace went away, and its marketplace ID is the same ID the Plugins API returns, so it can be compared with the marketplaces the sheet had on file.